# How to run a fair trial of Claude Sonnet 5.6 against Claude Haiku 5.5 at high effort

A catalogue-cleanup job on Claude Haiku 5.5 is being tested at `xhigh`. Effort, sent as `output_config.effort` in the Messages API, sets how many tokens the model spends. On Claude Haiku 5.5, `xhigh` and `max` belong only where evals show a quality gain, and Claude Sonnet 5.6 should then be compared on performance, cost and speed.

1. **Remove any thinking-off setting from both arms.** Claude Haiku 5.5 returns a 400 error for `thinking: {"type": "disabled"}` at `xhigh` and `max`; omit the field or send `thinking: {"type": "adaptive"}`. Claude Sonnet 5.6 is stricter. Adaptive thinking is always on, and a type of `"disabled"` or `"between_tools"` gets a 400 error at every level.

2. **Use one Python function with no `thinking` field.**

```python
client = anthropic.Anthropic()

def run(model, effort, prompt):
    return client.messages.create(
        model=model,
        max_tokens=4096,
        messages=[{"role": "user", "content": prompt}],
        output_config={"effort": effort},
    )

prompt = "Merge these duplicate product titles: 'USB-C cable 1m', '1 m USB C cable'"
haiku = run("claude-haiku-5-5", "xhigh", prompt)
sonnet = run("claude-sonnet-5-6", "medium", prompt)
```

3. **Vary effort on Claude Sonnet 5.6.** It is the main control over thinking and cost. For an integration that used to run an earlier model with thinking off, the starting level is `low`.

4. **Watch for missing answers.** Thinking counts toward `max_tokens`, and Claude Sonnet 5.6 can hit the limit before it replies, especially at `max`. Lower the effort or raise the limit, which can go to 128,000 tokens, and stream the response once the limit is large.

5. **Record quality, cost and speed for each arm**, and keep the high Claude Haiku 5.5 level only if the gain appears.